**An API key sitting in a config file**

While tidying his Mac, a marketing analyst named Oren opens his Model Context Protocol (MCP) client's configuration file. The API key for his analytics service is there in readable text, and it has not changed in a year.

Long-lived secrets for local MCP servers should be kept out of plaintext configuration. Client configuration files are at a known, predictable location on disk, which makes a key stored there easy to find.

The preferred home is the operating system's secret store. On Oren's machine that is macOS Keychain. The equivalents are Windows Credential Manager on Windows and the freedesktop Secret Service on Linux. One condition applies: this works where the MCP client supports referencing the secret store, so Oren first checks whether his client does before moving the key.